On a pitch deck slide that defines a market, ✓ marks a segment that is included and × marks one that is excluded, and each segment should carry the right one. Two more checks complete the review: key players must sit under their correct segments, and the definition text must agree with the methodology of the underlying source. These checks for market definition slides are listed in the Content Mapping Reference, part of the pitch-deck skill in Anthropic's Pitch Agent plugin (anthropics/financial-services).